**Q: Which Claude model does Attention run on, and how long did integration take?**

Attention didn't settle on a single model. According to Anthropic's case study, the team behind the AI sales platform integrated three Claude models: Haiku, Sonnet and Opus. It selected among them task by task, based on two things, the complexity of the task and its latency requirements, meaning how quickly a response is needed.

As for timing, Attention integrated Claude into its core scoring pipeline in under two weeks. That figure applies to the core scoring pipeline specifically. The case study says the implementation confirmed that Claude was a fit for the product.